# Worked example: a bicycle shop's repair intake assistant on Claude Platform

A bicycle shop wants customers to upload a photo of a damaged part and receive a repair ticket. Four requirements map to four Claude Platform features.

**Step 1: understand the photo.** A customer sends a picture of a worn chainring. Vision is the feature that lets Claude read and analyze images sent to it, so the shop's backend passes the photo along with the customer's note.

**Step 2: check the stockroom.** Availability lives in the shop's own inventory program. The developer defines a custom tool for the lookup. Claude does not execute that tool. It asks for the call, the shop's code runs the lookup, and the same code returns the result to Claude.

**Step 3: produce a ticket that software can read.** The scheduling system expects the same fields every time: the part, the fault and whether a replacement is in stock. With structured outputs, the developer writes a JSON schema for the ticket, and Claude's response follows it.

**Step 4: decide how much Claude should spend.** A flat tire and a cracked frame need different amounts of attention. Effort controls how many tokens go into a response, so the shop can favor token efficiency on routine tickets and thoroughness on difficult ones.

**Later additions.** The platform's features and tools also include thinking, web search, file handling, streaming, computer use, fast mode and prompt caching. The shop lists these as candidates for a second version.